**How long can an already open event stream last?**

The answer depends on what opened it. On self-hosted Claude Managed Agents, a stream started with a single sign-on token closes one minute past the token's expiry. A stream started with a leaked key or worker token can outlast your credential cleanup and remain open until the servers are restarted. Check whether each server has a database before acting, because one without a database loses everything in a restart.